**Remote Control dropping when you switch sessions**

A Remote Control connection in Claude Code may be cut on purpose when the connected session carries a share link, or when Claude Code is unable to verify whether it does. Running `/remote-control` restores the connection. The disconnect is triggered by `/teleport` and `/resume`, which gained this step in version 2.1.325, released November 13, 2026.